The compliance-check skill in Anthropic's Legal Productivity Plugin says to escalate a regulatory development to senior counsel or leadership in five situations: a new regulation or guidance directly affects the organization's core business activities; an enforcement action in the organization's sector signals heightened regulatory scrutiny; an approaching compliance deadline requires organizational changes; a data transfer mechanism the organization relies on is challenged or invalidated; or a regulatory authority initiates an inquiry or investigation involving the organization.